**Why a member without the capability can still use Claude Tag**

An Enterprise admin may create a custom role that withholds Claude in Slack and then see its members still getting answers from Claude Tag. One cause is that the organization-wide gate is off, since role grants are ignored and all members keep access in that state. The gate is the toggle **Restrict to roles with Claude Tag access**, under **Access** on the **Slack** page's **Advanced** tab. Only after an Owner turns it on does the **Claude Tag in Slack** capability on a role start to count.